**Q: Which Compliance API endpoint gives me an inventory of our users' scheduled tasks? I'd like to remove stale ones from a script too.**

There isn't one. No endpoint in the Compliance API lists scheduled tasks, retrieves a single task, or deletes one, so neither the inventory nor the cleanup script can be built on this API.

What a Claude Enterprise organization can get is the sessions from some task runs. The remote session list, which covers sessions that run in the cloud, returns cloud runs of Cowork scheduled tasks, and you can retrieve those transcripts. The session endpoints are read-only as well, so they don't delete those sessions.